Stray letters appearing in the Claude Code prompt as hold-mode dictation starts are the result of using a plain letter, for instance `v`, as the dictation key. Claude Code recognizes a held key through key-repeat, and the letter types into the input while that warmup runs. Choose `Space` instead, or `meta+k`, a modifier combination that records from the very first press. Tap mode accepts most keys since it skips warmup. Some keys, `Caps Lock` among them, aren't delivered to terminal applications, and binding `Caps Lock` shows an error. The action that all these keys bind to is `voice:pushToTalk`.